Preserved thinking runs by default and stays on wherever a Claude model supports it, whether the request comes through the Messages API or through Managed Agents. Its job is to decide whether the model can use a thinking block, meaning reasoning from an earlier turn that your code sends back. Support is selective, however: only some Claude models have it, and each platform has its own set. The Claude API covers nine models, for example, while Claude Platform on AWS covers seven and Amazon Bedrock four.